**Q: The person who created our Enterprise Admin API key is leaving next month. I figure the key dies with their account and our Plugins API jobs will break that day. Right?**

No, the jobs will keep running. In Claude Enterprise, the Enterprise Admin API keys used with the Plugins API are owned by the organization, and a key continues to work after its creator has left.

Handle the key as a secret: don't share it, and don't check it into source control. One way to keep it out of your code is to supply it through the `ANTHROPIC_API_KEY` environment variable, as this Python SDK snippet expects:

```python
client = anthropic.Anthropic()

plugins = client.organization.plugins.list(owner_type="organization", limit=20)
```